Fallback credit's complete beta model list has ten entries: Claude Fable 5.2, Claude Mythos 5.2, Claude Fable 5.1, Claude Mythos 5.1, Claude Fable 5, Claude Opus 5.6, Claude Opus 5.5, Claude Opus 5, Claude Sonnet 5.6 and Claude Sonnet 5.5. The Messages API feature, which lowers the price of retrying a refusal on another model, supports every one of them on the Claude API, on Microsoft Foundry (hosted on Anthropic), and on both the Anthropic managed and Google managed versions of Claude Models on Google Cloud.